**What do "Concrete Poetry" and "Chromatic Language" mean in the canvas-design skill?**

Both are example design philosophies, or aesthetic movements, in the canvas-design skill from Anthropic's anthropics/skills repository. "Concrete Poetry" is communication through monumental form and bold geometry. Its visual expression includes massive color blocks, sculptural typography with huge single words and tiny labels, and Brutalist spatial divisions, summed up as "Polish poster energy meets Le Corbusier." "Chromatic Language" treats color as the primary information system, where color zones create meaning and small sans-serif labels let the chromatic fields communicate. The skill's shorthand for it is "Josef Albers' interaction meets data visualization."